# Field reference: what you read back from a Claude message batch in PHP

With Message Batches in the Claude API PHP SDK, several Messages requests are submitted as one batch. Information returns on two kinds of object: the batch itself, from `retrieve()`, and the result entries, one at a time from `resultsStream()`. The table lists which field answers which question.

| Field | Found on | Question it answers |
|---|---|---|
| `processingStatus` | the batch | Has processing finished? Wait for `'ended'`. |
| `$entry->customID` | a result entry | Which request is this? |
| `$entry->result->type` | a result entry | How did this one request turn out? |
| `$entry->result->message->stopReason` | a succeeded entry | What is the message's stop reason? |

**`processingStatus` and `type`.** These two fields work at different levels. The first tracks the batch as a whole, and the second reports the outcome of a single request, so neither can stand in for the other.

**`type`.** Four values are possible: `'succeeded'`, `'errored'`, `'canceled'` and `'expired'`. Compare against `'succeeded'` first, and touch `$entry->result->message` only inside that branch.

**`stopReason`.** The PHP property is camelCase and hangs off the message of a succeeded result.

**`customID`.** On a result entry the property has exactly this spelling, with a capital `I` and a capital `D`. The request side allows two spellings for the key, `customID` or `custom_id`, but the entry is read as `$entry->customID` in both cases. Avoid `customId` as a request key, because it is sent unchanged and the request then lacks a `custom_id`.

The three entry-level fields appear together in a typical loop:

```php
foreach ($client->messages->batches->resultsStream($batch->id) as $entry) {
    if ($entry->result->type === 'succeeded') {
        echo $entry->customID, ': ', $entry->result->message->stopReason, "\n";
    }
}
```